**I'm new to this. I assumed the default workspace would always show up when listing workspaces, but I can't find it. Bug?**

It isn't a bug. On the Claude API, `GET /v1/organizations/workspaces` (List Workspaces, part of the beta organization API) omits the organization's default Workspace from the response unless you opt in. The switch is `include_default`, an optional boolean query parameter that starts out as `false`. Pass `true` to have the default Workspace included:

```bash
curl "https://api.anthropic.com/v1/organizations/workspaces?include_default=true" \
    -H 'anthropic-version: 2026-10-21' \
    -H "Authorization: Bearer $ANTHROPIC_API_KEY"
```

Requesting it by ID through the `ids[]` filter doesn't get around this, because `include_default` is still honored with that filter.